**An importer that can no longer fetch finished work**

Each night, a seed catalog company generates thousands of plant descriptions as one bulk job on Claude Platform on AWS, and a separate importer loads the output into the shop. To stop the importer from polling job details, a developer adds this statement to its IAM role:

```json
{
  "Effect": "Deny",
  "Action": "aws-external-anthropic:GetBatchInference",
  "Resource": "*"
}
```

The next morning no descriptions have arrived. One IAM action, `aws-external-anthropic:GetBatchInference`, authorizes two routes: the one that returns a batch's metadata and the one that returns its results. Denying the action blocks both reads at once, so the statement also cut off the download. The importer needs `GetBatchInference` allowed to collect output, and that same grant lets it read the batch's metadata. A Deny on this action suits a role that should see neither.